A team building a wedding-seating planner wants its Claude agent's commands to run on its own server. The agent needs a home-built "check venue capacity" action, and it should remember each couple's preferences between sessions.

Claude Managed Agents supports this with a self-hosted environment (`config: {"type": "self_hosted"}`). The agent loop stays with Anthropic, while a worker process on your machine executes the tools. That worker can be run in two ways. The primary path is the SDK's `EnvironmentWorker`, whose `.run()` method loops until cancelled. The alternative is the `ant` CLI command `ant beta:worker poll`.

The CLI worker has two limits: its toolset is fixed, and it does not mount memory stores (stored files attached to a session). The planner needs a custom tool and a memory store, so both requirements point to the SDK worker. An agent needing neither could use the CLI.